**Bumping a Claude Enterprise member's cap temporarily. How do I capture the old value first? Python.**

List the member's effective limit, meaning the cap that currently applies to them, through the Spend Limits API, and store it for the rollback. The call sits in the Python SDK's `beta` namespace and needs an Enterprise Admin API key with `read:spend_limits`:

```python
import anthropic

client = anthropic.Anthropic()

rows = client.beta.organization.spend_limits.effective.list(
    user_ids=["user_01AbCdEfGh"], period=["monthly"]
)

for row in rows:
    if row.scope.type == "user":
        cap = row.amount or "unlimited"
        print(f"{row.scope.user_id}: {row.period_to_date_spend} of {cap}")
```

On rows where `scope.type` is `"user"`, `scope.user_id` identifies the member, `period_to_date_spend` shows their spend so far this period, and `amount` holds the cap. A null `amount` means that the member is unlimited. Both monetary fields are decimal strings in minor units, such as cents.